Zendesk's Claude-powered custom agents were used by one customer to automate duplicate merging, according to Anthropic's Zendesk case study. That customer handles more than 14 million service requests a year, and the automation reached 99% accuracy in its pilot. Custom agents are AI agents that Zendesk customers create for service work specific to their own business.